The gateway at a media company exposes Claude Sonnet 5 under the name `newsroom-main`. The Claude app cannot tell which model that is, and the operations engineer wants it treated with the right effort levels and limits.

Claude Desktop on 3P provides the `behavesAs` string attribute on an `inferenceModels` entry. It names the Claude model behind an ID that the app cannot identify, such as a gateway alias, and the ID then gets that model's effort levels and limits:

```json
[{"name": "newsroom-main", "behavesAs": "claude-sonnet-5"}]
```

The value is a Claude model ID. Region prefixes, dates and upper case are fine. A family name without `claude-`, such as `sonnet-5`, is ignored, and the model picker also ignores a model that Claude Desktop does not know. If `name` itself contains a Claude model name with its version, Claude Code uses that model and ignores `behavesAs`.